**Q: I heard that Claude Code refuses to `rm` your home directory, even when the command sits inside a script. Is that true?**

That is right for macOS, Linux and WSL, starting with Claude Code 2.1.347. The release added a check that refuses to `rm` three kinds of target: your home folder, the whole disk, or a top-level system folder. The refusal holds even when the `rm` is in a script.

The check has two exceptions. It does not apply on self-hosted runners, and it does not apply when Claude Code runs with a temporary config folder. In either of those setups, do not count on this check to stop such a deletion.